**Q: My Discord bot is in my server and Claude Code is running with the plugin. How does it learn which account is mine? I'd like to be the only one who can message it directly.**

You pair your account using a code. For the Claude Code Discord channel, a research preview plugin that pushes messages into your running session, DM your bot on Discord. The bot replies with a pairing code, which you enter back in Claude Code:

```
/discord:access pair <code>
```

To make yours the only account that can send direct messages, lock down access with the allowlist policy:

```
/discord:access policy allowlist
```

When the DM gets no response, make sure Claude Code was started with `claude --channels plugin:discord@claude-plugins-official`.